An infrastructure engineer at a furniture retailer once added a rule that refuses image requests unless they say which page they came from. Now the product gallery that his team shows inside Claude is blank on iPhones only, and he suspects a bug in the gallery's code.

The gallery is an MCP App, an interface that Claude renders for a connector's tool call, and its own code may be fine. His rule depends on the `Referer` header. WebKit on iOS leaves `Referer` off cross-origin subresource requests as part of its tracking prevention, as described in WebKit bugs 206521 and 179053. This happens in both Safari and the Claude iOS app. A server that requires a `Referer` before allowing a request therefore rejects the MCP App's iOS traffic, even though the same app works elsewhere.